Writing the first words of the assistant's reply yourself no longer works once a request targets Claude Sonnet 5.6. Anyone moving from Claude Haiku 4.5, Claude Sonnet 4.5 or Claude Sonnet 4 should check every place that appends such an assistant turn, because the model accepts only conversations whose last message is a user message. The technique is named prefill, and the Messages API rejects it with status 400 and this text:

```text
This model does not support assistant message prefill. The conversation must end with a user message.
```